**Pretty new to Claude Tag here, and I keep seeing Bundles and Plugins mentioned together. If a Bundle has some Plugins in it, where do those Plugins actually end up loading?**

They load in the sessions that can use that Bundle. In Claude Tag, a Bundle holds Plugins, and a session that is able to use the Bundle gets those Plugins loaded.

To find out which Plugins a given Bundle brings to those sessions, call Get Bundle Plugins, a beta organization endpoint of the Claude API: `GET /v1/organizations/claude_tag/bundles/{bundle_id}/plugins`. Put the Bundle's `capp_` identifier in the path, and read the `plugin_ids` array in the response. Those are the identifiers of the Plugins the Bundle holds.